**Keeping a containerized MCP Inspector off the network**

To limit an MCP Inspector v2 container to your own machine, publish its port on loopback:

```
-p 127.0.0.1:6274:6274
```

Dropping the address and writing `-p 6274:6274` opens all host interfaces, so others on the network can load the page that reveals the token for a backend able to start processes. The MCP Apps listeners on `6275` and `6278` need the same treatment when published: each mapping begins with `127.0.0.1:`.